**Hard-coded values that cause trouble later in a Claude API federation setup**

Several Workload Identity Federation settings look harmless on the day they are written and fail when something changes. In this system, an issuer signs a workload's identity token and a rule maps that token to a service account. With Anthropic's Terraform provider, four literals deserve a second look.

*Signing keys in `jwks`.* Inline keys on the issuer stay the same until someone changes the configuration. An issuer declared without them finds its keys through OIDC discovery, which is the recommended route:

```hcl
resource "anthropic_federation_issuer" "github" {
  name       = "github-actions"
  issuer_url = "https://token.actions.githubusercontent.com"
}
```

*ID strings on the rule.* The API can't archive an issuer or service account that a rule still refers to, unless that rule is archived. Terraform removes the rule first when the link is a reference, so write both links that way:

```hcl
issuer_id = anthropic_federation_issuer.github.id
target = {
  service_account = { service_account_id = anthropic_service_account.ci.id }
}
```

*A `subject_prefix` read too loosely.* Despite the name, a value with no trailing `*` has to equal the token's entire subject. The field suits issuers whose subject format never varies, and the value should name your organization or project plus the branch or environment. GitHub Actions writes its subject in more than one format, so matching on claims works better there.

*An `audience` added by habit.* The field is for workloads that mint tokens with a custom audience. When yours don't, leave it unset.